In a warehouse operations team, a logistics coordinator wants last quarter's shipments. His filter compares a column stored as text with a calendar date, and the database refuses, complaining that the two sides are different kinds of value.

This is a type mismatch, one of the failures covered by the `sql-queries` skill in Anthropic's Data Analyst plugin (`anthropics/knowledge-work-plugins`). The fix that the skill gives Claude is to cast explicitly when comparing different types. A cast converts a value to a named type, so that both sides of the comparison are the same kind. The skill shows two ways to write a cast to a date:

```sql
CAST(col AS DATE)
col::DATE
```

For the coordinator, that means converting the text column before the comparison:

```sql
WHERE CAST(col AS DATE) >= DATE '2024-01-01'
```